**Reference card: where each Claude model supports fast mode through the Messages API**

Only select Claude models offer fast mode, the faster inference configuration that raises output tokens per second by up to 2.5x at premium pricing. Status varies with the model, the platform and the API, so support in one place says nothing about another. This card starts from the model and covers the Messages API.

**Claude Fable 5.2 and Claude Mythos 5.2** share one footprint. Fast mode is available for them on:
- the Claude API
- Claude Models on Google Cloud (Anthropic managed)
- Claude Models on Google Cloud (Google managed)
- Microsoft Foundry (hosted on Anthropic)

**Claude Opus 5.6** has fast mode on the two Google Cloud platforms, Anthropic managed and Google managed. It is not listed for the Claude API or for Microsoft Foundry.

**Claude Opus 5.5** has fast mode available on:
- the Claude API
- Claude Models on Google Cloud (Anthropic managed)
- Microsoft Foundry (hosted on Azure)

It is absent from the list for Claude Models on Google Cloud (Google managed).

**Claude Opus 5** has fast mode in research preview on the Claude API.

Read by platform, the card shows two splits. The Google Cloud platforms differ by one model in the Messages API: the Anthropic managed platform lists four, and the Google managed platform lists the same set without Claude Opus 5.5. The two Microsoft Foundry hosting options have no fast mode model in common, since Azure hosting carries Claude Opus 5.5 and Anthropic hosting carries Claude Fable 5.2 and Claude Mythos 5.2. Managed Agents has its own, shorter lists, and the Google managed platform has none for fast mode.